**Mounts, credentials, and profile on the browser host**

The browser host, which is the container or VM where the browser runs for the beta browser toolset in the Claude Python and TypeScript SDKs, follows four content rules. Host mounts are limited to the upload and download directories you configured, and there are none if you configured neither. No filesystem is shared with other tools that Claude can call. The environment contains no credentials. The browser begins with a fresh profile.